**Planning checklist: what a person does in claude.ai and what a script can do**

Before scheduling a Claude Tag rollout, sort the work into two columns. The Claude Tag API manages Claude Tag in Slack, but it is in beta, it serves Claude Enterprise organizations only, and it leaves some tasks to the claude.ai interface.

**Assign to a person working in claude.ai**

- [ ] Create the Enterprise Admin API key. The primary owner does this on the API settings page (**Organization settings > API**). A key from the Claude Console won't work, so book time with the primary owner early.
- [ ] Connect the Slack workspace or Enterprise Grid. Disconnecting one later also happens here.
- [ ] Set the organization's Slack defaults on the **Slack** page in Claude Tag settings.
- [ ] Manage Claude Tag spend limits.
- [ ] Change any Claude Tag setting outside the six settings that the API covers.
- [ ] Delete any Claude Tag Bundle that is no longer wanted.

These are examples of tasks that stay in claude.ai, and the list isn't guaranteed to be complete, so confirm that an endpoint exists before promising to automate something.

**Decide before the key is created**

- [ ] Will the script call `GET` endpoints? Ask for the `read:claude_tag` scope.
- [ ] Will it call `POST` or `DELETE` endpoints? Ask for the `write:claude_tag` scope.
- [ ] Will it do both? One key can hold both scopes. No other scope opens the Claude Tag API.

**Check in the script**

- [ ] Any cURL call sends `anthropic-beta: experimental-claude-tag-2026-10-21`.